**Mods and the appearance of the Code tab**

A mod is a customization for Claude Code. Before Anthropic published the Claude changelog entry titled "Theme Claude Code on desktop," mods could already change what Claude Code does. That entry announced a second use for them: users can now theme Claude Code in the Claude desktop app with mods, setting the colors of the Code tab and placing a backdrop behind the conversation. The update therefore widened the reach of mods from behavior to appearance.

A theming mod has three visual controls, according to the entry. It can set the Code tab's colors. It can pick light mode or dark mode. It can also put a backdrop behind the conversation, and the backdrop may be an animated one.

Two conditions apply. Theming is offered in the Code tab of the Claude desktop app, which is the place the announcement names. Changing colors also depends on the version of Claude Code in use, and it needs Claude Code 2.1.324 or later. The changelog attaches that minimum version specifically to color changes.

In the changelog's own classification, the entry appears under the Plugins feature, the Desktop surface and the Engineering department.